**Are we ready to announce it?**

Launch is Monday, and project manager Aisha must tell her CIO whether anything technical is still open. The Claude Enterprise pre-launch checklist gives her nine items to confirm:

- Important considerations reviewed before setting up identity management
- Domain verified, then single sign-on (SSO) configured and tested
- User provisioning configured
- Security review completed with IT and information security teams
- Data retention policies documented
- Compliance API and Audit log access configured
- Connectors set up
- Admin roles assigned
- Claude Code seat configuration completed

Order matters in the second item, since SSO can't be configured until the domain is verified. The last item exists because only some seat types include Claude Code. These steps belong to Technical Setup, the phase to complete before launching Claude to the organization.